**Q: I'm writing a Claude Code slash command that deploys my app. Is there a recommended way to undo the deploy if it breaks?**

Yes. The `advanced-workflows.md` reference of the command-development skill, part of the plugin-dev plugin in `anthropics/claude-plugins-official`, shows a "Rollback on Failure" pattern. The command first records the previous version, then runs the deployment. If the exit status is nonzero, it reports the failed deployment, runs a rollback script and points the user to the logs. The `` !`...` `` syntax is Bash execution inside a slash command.

```markdown
Saving current state for rollback...
Previous version: !`current-version.sh`

Deploying new version...

!`deploy.sh`

if [ $? -ne 0 ]; then
  DEPLOYMENT FAILED

  Initiating automatic rollback...
  !`rollback.sh`

  Rolled back to previous version.
  Check logs for failure details.
fi
```

The names `current-version.sh`, `deploy.sh` and `rollback.sh` are example placeholders, so you substitute your own scripts.